**Admin here. Can I limit a sensitive connector to one channel in Claude Tag?**

Yes. Claude Tag, Anthropic's product for adding @Claude to Slack, is added per channel, and admins decide which tools Claude can reach and read. A sensitive connector can be confined to a single private channel. Admins can also go the other way and enable broader access for specific tools and resources. These choices aren't fixed at setup, because they can be adjusted at any time from the admin console.